**Serving a custom response from the Agent Proxy**

Sometimes the session should get a reply composed by the operator's own code on Claude Code's self-hosted Agent Proxy. The request hook, an executable named `request`, can supply it by printing a full HTTP/1.1 response to standard output. Nothing gets filled in for it, and the proxy's sole validation is that some output exists. Those exact bytes reach the session, after which the connection is closed. The hook selects this behavior by exiting with code 3.